**Values of `event_deltas[]`: `agent.message` and `agent.thinking`**

The `event_deltas[]` query parameter of the beta Managed Agents Stream Events endpoint in the Claude API accepts one or more event types to preview, and it may be repeated. Previews are sent only for the types requested.

```
GET /v1/sessions/{session_id}/events/stream?event_deltas[]=agent.message&event_deltas[]=agent.thinking
```

With `agent.message`, the stream carries `content_delta` fragments. With `agent.thinking`, the preview is start-only: it signals that the agent has begun extended thinking, and the `agent.thinking` event itself concludes it.